Marisol plans weddings, and every time she asks Claude for help with the Okafor reception she pastes in the same guest list and style notes again. She also moves between her office computer and her other devices during the day.

A project in Claude Cowork fits this. It groups related tasks into one dedicated workspace with its own files, context, instructions, and memory, so the reception can have a workspace to itself. Classic projects work the same way in Cowork and in Claude. New projects that Marisol creates in Cowork are saved to her Claude account, which lets her pick them up from another device.

One exception concerns Team and Enterprise plans without Chat and Cowork unified. There, a project created from an existing folder on the computer stays on that computer and isn't saved to the Claude account.